**Unified Claude on Team plans: one conversation for chat and Claude Cowork**

Unified Claude is Anthropic's name for an arrangement that brings chat and Claude Cowork together in a single conversation. Anthropic announced in the Claude changelog that Unified Claude had become generally available on Team plans, and the entry lists Claude as the product and Team as the account type.

The first change that a member of a Team plan organization meets is at the start of a conversation. Once Unified Claude is on for the organization, every conversation begins as a chat, and the member no longer chooses between chat and Claude Cowork. This behavior depends on the feature being on. General availability means that Team plans can use Unified Claude, and the new way of starting applies after it has been enabled.

The second change appears when a request needs more than a chat reply. If a task has to run code or work with files, Claude continues the same conversation in the cloud and returns the finished work. The member stays in the conversation that was already open.

That cloud continuation has a practical result for people who move between devices. According to Anthropic, a task started on the web can be picked up on desktop or on mobile.

Taken in order, the flow has three stages: the conversation opens as a chat, it continues in the cloud when code or files are needed, and Claude returns the finished work.